A PHP plugin vendor writes product descriptions for online craft stores, and one store chain has supplied its own encryption key. When the developer tries to attach that key, the call fails, and rerunning it changes nothing.

On a platform that offers Enterprise Frontier Safeguards (EFS) to its customers, this attach step can return `key_profile_mismatch`. The place to look is the external key, the record of the customer's key, and specifically its user profile ID field. In the PHP SDK that field is `userProfileID`. The API name is `user_profile_id`, Java uses `userProfileId`, and C# and Go use `UserProfileID`.

If the value is wrong or missing, the developer can delete the external key and add the chain's key again. That route has a second condition: no workspace may be using the key. The developer confirms both before deleting anything.